Two builds of a podcast-indexing service share identical request code that compels Claude to call a tagging tool. Production, on Claude Fable 5, works. Staging, on Claude Fable 5.2, returns a 400 every time, and the developer suspects the capability was removed from the whole API.

The capability still exists; the restriction is model-specific. Forced tool use in the Claude API means `tool_choice` set to `{"type": "any"}` (at least one tool) or `{"type": "tool", "name": "..."}` (the named tool).

- **Accept both values:** Claude Fable 5 and Claude Opus 5.
- **Reject both with a 400:** Claude Fable 5.1 and 5.2, Claude Mythos 5.1 and 5.2, Claude Opus 5.5 and 5.6, Claude Sonnet 5.5 and 5.6.

Before production moves to Claude Fable 5.2, the code should switch to `{"type": "auto"}`, ask for the tagging tool in the prompt, and retry when no call comes back.